**Q: I have several Node majors installed. How do I make the Anthropic TypeScript SDK's ecosystem tests exercise each of them, and how does the runner locate them?**

Pass a list of majors to `--node-versions`:

```sh
pnpm test:ecosystem --node-versions 20,22,24
```

The flag affects projects whose `project.json` sets the optional `perNodeVersion` field. Each of those runs once per listed, installed Node major instead of once under the current `node`.

To locate a major, the runner looks where actions/setup-node, nvm, fnm or volta install it. It can also find one through the environment variable `$ECOSYSTEM_NODE_<major>`, whose value is a bin directory.